**What exactly does the `"skills"` lock remove in Claude Code?**

*Before I roll this out: which skills vanish, and do custom commands go too?*

Custom commands go too. With this in Claude Code's `managed-settings.json`:

```json
{
  "strictPluginOnlyCustomization": ["skills"]
}
```

Claude Code no longer loads skills from `~/.claude/skills/` and `.claude/skills/`, custom commands from `~/.claude/commands/` and `.claude/commands/`, or skills and commands under directories passed with `--add-dir`. Skills from MCP servers that users, projects and `--mcp-config` add are blocked as well.

Bundled skills and skills in the managed policy directory keep loading. So do skills from plugins, with the exception of skills-directory plugins, the plugin folders users keep under `~/.claude/skills/` or `.claude/skills/`. The setting works only in managed settings, and the skills surface is not locked by default.